**Q: My interview-practice bot runs for forty-odd turns, and Claude needs to remember all of it. Is there a way to avoid reprocessing the same transcript again and again?**

Use incremental prompt caching on the Messages API. It maintains the context of an ongoing conversation without repeatedly processing the same information. You still send the history, and on each turn you place `"cache_control": {"type": "ephemeral"}` on the final block of the final message.

Once that is set up properly, each request writes only the new assistant and user turns to the cache, reported in `cache_creation_input_tokens`. The conversation up to the previous turn is read from the cache and reported in `cache_read_input_tokens`. Earlier blocks are read and refreshed when the next request comes within 5 minutes on the default lifetime.